A refusal in Claude Managed Agents has two effects: it ends the current turn, and it leaves the session idle. On Claude Platform, a refusal is the outcome when a safety classifier declines a request. Inside a Managed Agents session, the turn in progress does not continue past that point. An application that drives the session should therefore expect a refusal to appear as a finished turn and an idle session.